**Suggesting a plugin before the first message**

A marketplace operator who wants Claude Code to suggest a plugin the moment a session opens, while the user has yet to send anything, has a single signal to work with. Command names, hostnames, files read and manifest dependencies can't match that early. Only the working directory can, and the operator describes it with glob patterns in the `cwd` array under `relevance.signals` in the plugin's `marketplace.json` entry. In the terminal, the suggestion also depends on an administrator having allowlisted the marketplace in managed settings.